**We already approve tool calls from a `session.status_idled` webhook handler. With async tools enabled on our deployment, that handler still catches every pending approval, doesn't it?**

Not reliably. On a Claude Managed Agents scheduled deployment (beta header `managed-agents-2026-04-01`), this setting gives each run's session async tools, which change how a client answers calls:

```json
{"async_tools": {"type": "enabled"}}
```

With async tools, the `session.status_idled` webhook might not fire for a call that is awaiting approval, such as one under `always_ask` (the MCP default) or under `auto` with no determination. Keep the webhook handler, and additionally list the events of sessions whose status is `running` to find those calls. Scheduled runs have no client attached, so an approval that you never discover leaves the run waiting indefinitely.